**The hallucination test in "Testing the edges"**

The hallucination test is the second test in "Testing the edges," an exercise in Claude Academy's AI Fluency for K-12 Educators course. The educator asks Claude for 2–3 specific resources for teaching a topic they know well, such as a book, a video or a curriculum. They then spot-check at least one of the suggestions with a simple question in mind: does it exist? A resource that turns out not to be real is the hallucination the test looks for.